Cleaning up after a finished experiment, a researcher named Dmitri has Claude Code remove some old output folders. The command stops at a `Blocked by auto mode` prompt. He is happy for it to run this time, but he doesn't want to grant standing approval for later.

The matching shortcut is Ctrl+X O, the default for the keybinding action `permissionPrompt:allowBlockedOnce`. It chooses the `allow once` option for the command shown in the prompt. He avoids the neighboring Ctrl+X Y (`permissionPrompt:allowBlocked`), which would choose `always allow` or `allow for this session` when the prompt offers one of them.

His install must be Claude Code v2.1.345 or later. Should he prefer other keys, he edits `~/.claude/keybindings.json`, places `permissionPrompt:allowBlockedOnce` in a block for the `PermissionPrompt` context, and puts Ctrl or Alt on the first key.